# How to clear the "Routines aren't enabled" reply in Claude Tag

Use these steps when Claude Tag, the feature that puts Claude in your Slack channels and DMs, responds with this message:

> Claude Tag is unavailable because Routines aren't enabled for your organization. Admins can manage Routines at claude.ai → Admin settings → Capabilities → Remote sessions.

The reply says Routines, but the setting to look for is labeled **Scheduled tasks**. Two causes are possible: that switch is off for the organization, or a restriction on the organization is blocking Claude Tag. While the condition lasts, Claude does no work, and anyone who mentions it in a channel or DMs it sees the same text.

## Steps for an admin

1. Go to **Organization settings > Capabilities**.
2. Find the **Scheduled tasks** switch and turn it on if it is off.
3. Mention Claude again in Slack. A normal reply confirms that the setting took effect.
4. Contact your account team in any of three cases: the switch was already on, it can't be changed, or turning it on didn't clear the reply.

## A similar message that needs no setting change

Sometimes Claude can't check the setting at that moment and answers:

> Couldn't verify your organization's settings right now. Please try again in a moment.

This text reports an incomplete check. It doesn't mean that scheduled tasks are off, so the remedy is to wait briefly and mention Claude once more.